**Moving from Bedrock to Google Cloud: do we keep the live text preview?**

*Our agent UI shows replies as they're generated, using event deltas from Claude Managed Agents on Amazon Bedrock. We're weighing a move and want to know where else this works, and whether the model list shrinks.*

You keep it. Managed Agents event deltas are available on four platforms: the Claude API, Amazon Bedrock, Claude Platform on AWS, and Claude Models on Google Cloud (Anthropic managed). On each of the four, the status is beta and the feature covers all Managed Agents models, so the model list stays the same. The required beta header is `managed-agents-2026-04-01`. Previews are opt-in for each stream connection through the `event_deltas[]` query parameter.